**Can our Claude Desktop users authenticate to inference with our own identity provider? We run a third-party deployment.**

On the gateway and Bedrock providers they can. Claude Desktop v2.7032.0 (2026-09-22) added this credential kind for third-party (3P) deployments:

```
inferenceCredentialKind: "external-idp"
```

With it, users sign in through your organization's OpenID Connect identity provider. You configure the sign-in with two keys shared by both providers, `inferenceIdpOidc` and `inferenceIdpAuthFlow`. Sign-in uses the system browser by default, and the OS Microsoft Entra broker is the alternative. The signed-in user's token is then sent as the Bearer credential on every inference request. On Bedrock that token goes to a proxy that validates it, so `inferenceBedrockBaseUrl` is required and the models must be listed in `inferenceModels`.